Button clicks and form submissions reach a Zoom chatbot as separate webhook events, so the code that reacts to a pressed button and the code that reads submitted form data respond to different event names. The `build-zoom-team-chat-app` skill of the partner-built Zoom plugin gives the Chatbot API names: a submitted form arrives as `chat_message.submit`, and a clicked button arrives as `interactive_message_actions`.